Context editing and the MCP connector are Claude API features that use the beta endpoint in the Anthropic Java SDK. Their types include `BetaContextManagementConfig` for context editing, plus `BetaMcpToolset` and `BetaRequestMcpServerUrlDefinition` on the MCP side. Beta calls also have their own `MessageCreateParams`, `BetaMessage` and `BetaStopReason`. Every one of these classes comes from the package `com.anthropic.models.beta.messages`.

```java
import com.anthropic.models.beta.messages.BetaMcpToolset;
import com.anthropic.models.beta.messages.BetaRequestMcpServerUrlDefinition;
import com.anthropic.models.beta.messages.MessageCreateParams;
```